**Questions and answers: monday.com and Claude**

**What did monday.com change?**
It rebuilt its work management platform around Claude as an agent-first product, based on a model of humans and AI agents collaborating. It did so after hitting a ceiling with add-on AI features, according to Aleksandra Todorova's claude.com article of August 20, 2026.

**Who uses monday.com, and what was it originally?**
More than 250,000 companies manage their work with it, ranging from small and midsize businesses to Fortune 500 organizations. At launch, more than a decade before that article, the core product was a visual interface for automating workflows and managing projects.

**How does the company describe the decision?**
Chief product and technology officer Daniel Lereya said, "The shift to an agent-first product was one of the most significant decisions we've made as a company." He said it required fundamentally reimagining what the platform should do, not just adding AI to existing workflows. His stated vision is a place where people and AI agents work together seamlessly, with Anthropic and Claude as trusted partners.

**When did the rebuilt product launch, and how much has it been used?**
It launched in May 2026 and draws on the platform's already built-in context, workflows, boards, permissions, and governance. The article describes it as the most significant change in monday's history and reports more than 5 million customer interactions with agents since launch.

**How do customers use Claude in it?**
There are four capabilities: monday Agents, Bring Your Own Agent (BYOA), Pre-built Agents, and the Claude Coding integration.

**What is a Pre-built Agent?**
It is a Claude plugin turned into a specialized teammate and offered in the monday Agents Store. Legal teams can run a legal plugin as an agent within their own workflows, and finance teams can do likewise with theirs.